The bill for a market-research agent shows the same server tool work charged twice on some jobs. In each case the first model ran server tools and then refused, and the developer's code resent the original request to another model.

He is redeeming fallback credit tokens, which the Claude API returns on refusals under the `fallback-credit-2026-07-01` beta. When server tools ran before the refusal, the token must continue the response, meaning the retry includes the refused `content` so the new model picks up from it. What happens when the retry skips this depends on the redemption mode. With `best_effort`, the API serves the request, so the server tools run again and are billed again; the outcome reason is `continuation_only`. With `strict`, the API returns a 400 error. He can add the refused `content` to the retry, and choose `strict` to have an omission rejected.